Marisol runs a small online pottery shop and handles its website herself. She already uses an AI agent for writing tasks and wonders whether a ready-made add-on exists for work on how her pages show up in search. She also wants to know who made such a tool before she looks further.

The Claude plugin marketplace on claude.com lists a plugin called SEO Skills. SEO stands for search engine optimization. The plugin provides 9 SEO and Search Console skills for AI agents, which matches the kind of work Marisol has in mind. Its listing names Surendran B as the maker and carries the mark "Anthropic verified", which answers her question about its origin. She can read the listing at https://claude.com/marketplace/plugins/seo-skills.